**Q: On our self-hosted Claude Code runner, what happens to a session somebody re-opens and then gives nothing to do? Can I see how many there are?**

Claude Code 2.1.337 changed how the self-hosted runner handles these. A session that is re-opened with nothing to run is released at `--release-idle-session-min`, if that time comes sooner. The "if that is sooner" condition matters: the flag's value brings the release forward only when it is the earlier point.

For visibility, the runner has a metric named `ready_idle_sessions`, which counts such sessions. An operator uses `--release-idle-session-min` for the release timing and reads `ready_idle_sessions` for the number of re-opened sessions with nothing to run.